Over 70% of consumer transactions in Latin America involve WhatsApp, according to an Anthropic customer case study. Shoppers write straight to sellers with their questions and negotiate what they buy in the chat. Businesses have trouble keeping pace with the resulting flood of messages, which makes the process inefficient. To streamline this kind of commerce by message, the startup BrainLogic launched an AI assistant named Zapia.